**Q: What kicks off the pull request review example in the Claude Code Base Action README, and what does it ask Claude to do?**

The workflow fires on `pull_request` events of two types, `opened` and `synchronize`. Its job runs on `ubuntu-latest` and first checks out the code with `actions/checkout@v6`, setting `fetch-depth: 0`:

```yaml
on:
  pull_request:
    types: [opened, synchronize]

jobs:
  code-review:
    runs-on: ubuntu-latest
    steps:
      - name: Checkout code
        uses: actions/checkout@v6
        with:
          fetch-depth: 0
```

The next step runs `anthropics/claude-code-base-action@beta` with this prompt: "Review the PR changes. Focus on code quality, potential bugs, and performance issues. Suggest improvements where appropriate. Write your review as markdown text."